**My agent on the Claude API runs hundreds of tool calls. Can I cap total tokens across the whole task without cutting it off mid-thought?**

You can approximate a cap with threshold compaction, a beta Messages API feature (header `compact-2026-01-12`) that summarizes older context once input tokens reach a level you choose. In the `compact_20260112` edit, set a `trigger` for that level and set `pause_after_compaction` to `true`, so the API stops after writing each summary. Your code keeps a counter of those pauses. Multiplying the count by the trigger value gives an estimate of cumulative token use. Once the estimate reaches your budget, ask the model to finish up, which ends the task gracefully. The figure is an estimate, not an exact token count.